**Q: I asked Claude for companies with "strong performance" and the list wasn't what I had in mind at all. What went wrong?**

The wording was ambiguous. Phrases like "strong performance" or "good companies" mean different things to different analysts, so a financial prompt that relies on them can lead Claude to results that don't match your criteria. The fix is to define your criteria explicitly with quantitative thresholds, meaning a named metric paired with a cutoff. Decide what strong performance means for your analysis and write it as numbers, for instance revenue growth above 5% or a price-to-earnings (P/E) ratio below 15. Claude then works from your definition of the term.